**Q: Started a stream with `anthropic.messages.stream()` in TypeScript. What do I await to get the result, or just to know it's over?**

The Anthropic TypeScript SDK's `MessageStream` offers three promises, depending on what you need. `await .finalMessage()` resolves with the last message received from the API, and it throws if no such message exists. `await .finalText()` resolves with the text of that last message. `await .done()` is an empty promise that resolves when the stream is done, which suits code that handles output in event listeners and only needs to wait.

```ts
const stream = anthropic.messages.stream({
  model: 'claude-sonnet-5-6',
  max_tokens: 1024,
  messages: [{ role: 'user', content: 'What are the first 3 prime numbers?' }],
});

const message = await stream.finalMessage(); // the last message
const text = await stream.finalText();       // only its text
```